**Walls of text after switching to Claude Fable 5.1**

*We share one prompt across models, and it includes a long block demanding prose, banning bold and restricting lists. On Claude Fable 5.1, even material that needs structure comes out as paragraphs. Should I add more exceptions?*

Take the block out for that model, or swap it for a shorter formatting rule. Claude Fable 5.1 already formats sparingly, so it doesn't need a heavy anti-Markdown prompt, meaning a detailed set of instructions that pushes output toward prose and away from lists, bold and italics.

A prompt that strict can suppress structure the content needs, and whether it does depends on the model. If you keep a shared prompt, treat the formatting portion as model-specific and give Claude Fable 5.1 the short version or none at all.